Code-review results in Claude Code can arrive as structured data so that Claude Code is able to display them. Each entry names the file involved, summarizes the issue, and describes the scenario in which it fails, and an entry can optionally be labeled with a `category` slug such as `test-coverage` or `correctness`. The trigger is a set of active code-review instructions telling Claude to report this way, and the tool it calls is `ReportFindings`.